**Q: I'm writing the test plan for our Claude Opus 5.5 to 5.6 upgrade. What known trouble spots should it cover?**

Anthropic named two when Claude Opus 5.6 launched on December 21, 2026.

The first is conversation editing. Code written for Claude Opus 5.5 can break on Claude Opus 5.6 if it edits a conversation's system prompt, its tools, or its earlier messages, so test every path that does so.

The second is timing. On Claude Opus 5.6, thinking summaries arrive after the reasoning ends. If your interface shows those summaries live, add another progress indicator.

Conversation editing was given as an example of what can break, so it may not be the only cause. Work through the Claude Opus 5.6 migration checklist before you switch.